**The one Managed Agents setup that qualifies for ZDR**

Only self-hosted Managed Agents under Legacy ZDR is exempt from the general rule, which is that Claude Managed Agents, a beta feature, does not qualify for zero data retention (ZDR). Session transcripts stay stored until the developer deletes them. This persistence is what it means for Managed Agents sessions to be stateful resources.